Having every Claude Code session begin ready to build depends on the needed tools being installed in advance. When an organization runs sessions on its own infrastructure, it can put its compilers, SDKs and internal CLIs into the environment ahead of time. Anthropic labels this benefit customizability in its August 2026 description of self-hosted environments for Claude Code.